To match a dashboard to an organization's visual standards, have it open more quickly, and control how often it refreshes, users have three options that Anthropic described in the Claude changelog. A dashboard can follow the organization's design system, caching makes it load faster, and a refresh cadence can be set separately for each dashboard. These options are part of Claude Data, the generally available version of what was called Claude Dashboards.